**Analytics API parameters that a tenant usage key refuses**

Some Analytics API parameters don't work with a tenant usage key in Claude for Government. These beta keys return no member names, email addresses, or IDs, and `group_by[]=actor`, `actor_ids[]`, and `exclude_deleted_users` each cause a 400 error. Figures by member call for an organization's key. Dropping the parameter or switching to an organization's key is also the fix for the 400 message `<parameter> is not available to a tenant's key`.